Shortly after Viktor sped up the live view in his Python content pipeline, the worker began crashing now and then. The log shows the parser choking on `"word_count": undefined` in a tool call, where a number was expected.

The speed-up was fine-grained tool calling in the Claude API, enabled by setting `eager_input_streaming` to `True` on the tool. It disables JSON validation on the API side, so the generated arguments might contain invalid JSON like that value, and it reaches the application unchecked. Viktor needs to guard his parsing:

```python
try:
    parsed_args = json.loads(chunk.snapshot)
except json.JSONDecodeError:
    print("Received invalid JSON, continuing...")
```

In this code, `chunk` is a streamed event of type `"input_json"`, and `chunk.snapshot` is the cumulative JSON built from all chunks received so far. The `except` branch is where his application handles the invalid JSON and keeps running.